A bike-rental company's developer is adding a weekly "percent of checks passed" figure to a security report and plans to count Anthropic records marked `completed` as passes. Those records are `org_security_control_attestation_updated` activities, part of Security posture in the Compliance API, and they do not belong in that figure. An attestation is a person's statement about a security control. It is not the result of a check.

Anthropic's mapping to the Open Cybersecurity Schema Framework (OCSF) 1.6.0, an open schema for security events, therefore says not to map `status` to `status_id` or to any pass or fail value. Copy it unchanged into `entity.data.status`, where it is the attestation's value:

```json
"entity": {
  "data": { "status": "completed" }
}
```

The report can show this value as what a person attested, separate from any check results.